Months ago Tomasz copied a block of environment settings from a friend's dotfiles and forgot about it. Now he wants to nudge his game-modding session along from his phone during lunch. Remote Control, the Claude Code feature that connects the Claude app to a session on his own computer, refuses with "Remote Control requires feature-flag evaluation" and names `DISABLE_GROWTHBOOK`.

Three variables share one remedy when this error names them: `CLAUDE_CODE_DISABLE_NONESSENTIAL_TRAFFIC`, `CLAUDE_CODE_DISABLE_FEATURE_FLAGS`, and `DISABLE_GROWTHBOOK`. Each turns off feature-flag evaluation, and the named variable has to be unset wherever it is set. There are two places to look: the shell environment and the `env` block of a `settings.json` file. For the shell, Tomasz deletes the export from his profile and runs:

```bash
unset DISABLE_GROWTHBOOK
```

If the variable also appears in an `env` block, he removes that entry too.